**Sosa Governor: a governance plugin for Claude Code**

Sosa Governor is a plugin listed in the Claude marketplace at claude.com/marketplace/plugins/sosa-governor. It brings what it calls SOSA governance to Claude Code. The acronym SOSA is built from four words: Supervised, Orchestrated, Secured, Agents.

According to its marketplace description, the plugin does four things. First, it classifies MCP tool calls by impact level, which means that each call is sorted according to how much impact it carries. Second, it enforces approval gates for high-impact actions. An approval gate is a point at which an action needs approval, and Sosa Governor applies these gates to the actions that are high-impact. Third, it tracks token budgets. Fourth, it maintains audit logs.

The plugin also ships a skill, which the listing names sosa-governor, written in lowercase with a hyphen. This skill works on demand and covers three kinds of work: governance audits, compliance checks and reporting. Its description gives phrases that signal when the skill should be used, among them "run SOSA audit", "check compliance", "show trust scores" and "SOSA report". A Claude Code user who says one of these phrases is making the kind of request that the sosa-governor skill is meant to handle.